**Who decides whether a question leads to a web search**

Suppose a user asks Claude, "What's the best exercise for gaining leg muscle?" Claude might respond by looking up current fitness research on the internet. Claude makes that decision automatically, judging from the question itself. What makes it possible on Google Cloud's Vertex AI is the presence of the web search tool's schema in the request's tools list, written here in Python:

```python
web_search_schema = {
    "type": "web_search_20250305",
    "name": "web_search",
    "max_uses": 5
}
```